Holiday season is close, and Anneke, who sells hand-roasted coffee from a WordPress shop built on WooCommerce, has questions piling up about what is in stock, who has bought what and which discount codes exist. She wants to know if Claude has a plugin suited to shop questions.

Wordpress MCP, a plugin in the Claude marketplace, includes a component called wp-woocommerce. It provides WooCommerce store management through the WordPress MCP Adapter. According to the listing, it is to be used when the user asks about "orders", "products", "customers", "sales", "inventory", "coupons", "WooCommerce", "store" or "ecommerce".

In those terms, Anneke's stock question concerns inventory, her buyer question concerns customers and orders, and her discount codes are coupons. She can get the plugin by selecting "Add to Claude" at claude.com/marketplace/plugins/wordpress-mcp.